Finding that your Azure workload receives v1.0 Microsoft Entra tokens rather than v2.0 means adjusting four parts of a Claude API Workload Identity Federation setup. Check the registered issuer URL, pick the matching **Token issuer** option in the Claude Console's **Connect workload** wizard, set the federation rule's audience to the token's `aud`, and use the version's client ID claim name if you match on it. Matches on the object ID and tenant ID need no edits, because both versions put the same values in `oid`, `sub`, and `tid`.